# Annotated example: frames of an animation as an ordered image set (Python SDK)

Claude accepts `image/jpeg`, `image/png`, `image/gif` and `image/webp`, but it uses only the first frame of an animated file. To discuss a loading animation, export its frames as still images and send them as a labeled sequence.

```python
import base64
import anthropic

def png_block(path):
    with open(path, "rb") as f:
        data = base64.b64encode(f.read()).decode("utf-8")
    return {
        "type": "image",
        "source": {"type": "base64", "media_type": "image/png", "data": data},
    }

client = anthropic.Anthropic()
message = client.messages.create(
    model="claude-opus-5-6",
    max_tokens=1024,
    messages=[
        {
            "role": "user",
            "content": [
                {"type": "text", "text": "Image 1:"},
                png_block("frame1.png"),
                {"type": "text", "text": "Image 2:"},
                png_block("frame2.png"),
                {"type": "text", "text": "What moved between these frames?"},
            ],
        }
    ],
)
print(message)
```

**One message.** Both frames share a `user` message, so they are analyzed jointly, which suits comparisons and sequences.

**Labels, then the question.** A short text block precedes each `image` block and gives it a name for this prompt and later ones. The question comes last.

**Continuing.** A later `user` turn carries just the new frames:

```python
next_turn = {
    "role": "user",
    "content": [
        {"type": "text", "text": "Image 3:"},
        png_block("frame3.png"),
        {"type": "text", "text": "Does this continue the motion in Image 1 and Image 2?"},
    ],
}
```

The first two frames remain available from the conversation history, which each request resends, so they need no second copy in this turn.

**The running total.** Above 20 images, a stricter dimension limit applies to every image in the request. Resent frames count toward the 20, as do images inside `tool_result` content such as computer use screenshots. On Amazon Bedrock and Claude Models on Google Cloud (Google managed), document blocks such as PDFs are added to the tally.